A build script in Kwame's project writes its output folder name to a file, and cleanup runs as `rm -rf "$(cat target.txt)"`. Claude Code's safety check keeps catching that line. He put a switch in the `env` block of his settings file, and nothing changed.

The check is one of Claude Code's critical-path checks: it covers a recursive `rm` whose target is entirely the output of a command substitution. `CLAUDE_CODE_DISABLE_SUBSTITUTION_RM_PROMPT=1` turns off that one check, and the other critical-path checks keep running.

His settings attempt failed because Claude Code ignores a copy of this variable delivered through a settings `env` block. It has to be in the environment that launches Claude Code:

```bash
export CLAUDE_CODE_DISABLE_SUBSTITUTION_RM_PROMPT=1
claude
```

Kwame also needs Claude Code v2.1.281 or later for the variable to work.